"Can I tell it what I care about before it sorts through all my chats?" asks a product manager who is consolidating his agent's history in the browser. He can. In Claude Managed Agents, Dreaming is the batch job that reads a memory store and past session transcripts and writes distilled memories into a new store, and it accepts an optional steering prompt that shapes how it organizes what it extracts.

While creating the dream on the Console's Dreams page, he toggles **Use custom instructions** and types the prompt. Anthropic's "Agents that remember" workshop from Code with Claude 2026 gives this example: "I am attending CwC, and I want to remember what I've learned." On the command line, the same text goes into the `--instructions` flag of `ant beta:dreams create`.